**Does Manual mode mean Claude asks about literally everything? We're on Enterprise, if that matters.**

It doesn't cover everything. In Claude's **Manual** permission mode, Claude asks before using new tools or opening new sites. Connector tools that you've set to **Always allow** can still run without asking, so review those settings if you expected a prompt for each use.

Your plan does matter for the starting point. Manual is the default on Enterprise plans, with one exception: the Cowork side panel in Chrome, where Manual is not the default. To confirm which mode a conversation is using on web or desktop, look for **Manual** or **Auto** at the bottom of the message box.